The read-only carve-out is the sentence in the advisor tool's Hard rule declaring that commands like ls, cat, grep and find are not state-changing. Anthropic added it to both the Haiku coding block and the Opus checkpoint block after measurement. The reported gains for these beta-feature system prompts, about 7.5 percentage points in Haiku coding pass rate and about 7 to 10 points on tasks where Opus under-called the advisor, therefore come from close variants and not from the exact published wording.